Sourcegraph is a code intelligence company in the software industry. Anthropic's customer case study lists it as a small company located in North America. It builds tools that developers use to search and navigate code across an entire codebase, and it helps them understand large codebases and automate changes across them. The company describes two areas of focus alongside its tooling: open-source sustainability and community engagement.